Four situations call for the same tool in Anthropic's Data Analyst plugin. A stakeholder presentation is coming and the analysis needs review first. Some calculations or aggregation logic need a spot-check. A SQL query has returned results and someone wants to confirm they look right. A report states conclusions, and it is unclear whether the data really backs them. The skill meant for each of these cases is validate-data, invoked as `/validate-data`.